A booking function that expects `passengers: int` has a type problem if a tool call arrives with `passengers: "2"` or `passengers: "two"`. Claude might send either form when the tool is not strict. To get `passengers: 2`, an actual integer, add `strict: true` to the tool definition in the Claude API request. That setting is strict tool use, which makes tool inputs follow the JSON Schema.